`client.Beta.Sessions.Resources.Add` is the Anthropic Go SDK method that attaches one more uploaded file to a Claude Managed Agents session that is already open. It takes the session ID as its positional argument and the file ID inside an embedded `BetaManagedAgentsFileResourceParams` struct. The returned value describes the attachment, and its `ID` is a session resource ID that begins with `sesrsc_`.

```go
resource, err := client.Beta.Sessions.Resources.Add(ctx, session.ID, anthropic.BetaSessionResourceAddParams{
    BetaManagedAgentsFileResourceParams: anthropic.BetaManagedAgentsFileResourceParams{
        FileID: file.ID,
    },
})
if err != nil {
    panic(err)
}
fmt.Println(resource.ID) // "sesrsc_01ABC..."
```